**`sessions.create(metadata={...})` in a self-hosted workflow**

`sessions.create(metadata={...})` is the place to record where a session's input files or GitHub repository live when the Claude Managed Agents (beta) environment is `self_hosted`.

```python
sessions.create(metadata={...})
```

The metadata holds pointers only. Your orchestrator reads them and fetches the files or clones the repository before dispatch. Anthropic mounts `file` and `github_repository` resources into the container in `cloud` environments alone, so the copying step on a self-hosted sandbox is yours.